An ID beginning with `enac_` belongs to a restriction or ban that Anthropic has opened on a Claude Platform user profile. Beside that `id`, the object gives its kind in `type` (`restriction` or `ban`), its cause in `reason`, and its start in `opened_at`. A `null` in `expires_at` means no end date; otherwise the field says when it ends by itself. The `action` field, meant for what the end customer can do to clear it, is always `null`. These objects appear in `enforcement_actions`, which is empty if none are open.